Keeping a good applicant available for a future opening is one benefit of a true reason in a rejection. An example reads: "the 608 Universal is the piece that ruled it out for this role. If you get it, send me a note — we hire a couple of times a year." Anthropic's Small Business plugin offers this wording in its hiring-screener skill, for cases where the reason is factual and genuinely useful. A fabricated reason is ruled out there, because the candidate may be able to check the lie and such lies circulate.